A tutoring app might wrap up a long lesson and want the next exercise to start from a condensed record of what was covered. The app can pick that moment itself and send Claude a single request asking for a summary of the conversation so far. Later turns build on the summary. The Claude API feature that does this is on-demand compaction, a beta that is used through the `compaction` request parameter and the `compact-2026-09-04` header.